**Q: Our MCP server publishes its own authorization server metadata with our company URL as the issuer, but a third-party identity provider actually mints the tokens. I figured the issuer field was just a label. Could it be why our Claude connector fails to authorize?**

It could be, because that field is more than a label. The `issuer` value in your authorization server metadata must match the issuer that signs your tokens. If the tokens come from a third-party identity provider while your metadata advertises a different issuer URL, validation can fail, and Claude shows "Authorization with the MCP server failed." Compare the `issuer` in the metadata document you serve with the issuer that signs your tokens, and correct the setup so that the two match.